A training lead at a logistics firm is drafting a one-slide outline of the skills her staff need to work well with AI. So far she has a loose list of tips in no particular order, and she wants a short structure that people can remember.

The AI Fluency Framework, taught in Claude Academy's course "AI Fluency: Framework Foundations", provides one. It has four competencies: Delegation, Description, Discernment and Diligence. Delegation involves deciding which tasks suit human expertise, AI capabilities or collaboration. Description is stating clearly what you need from Claude. Discernment is evaluating the quality of what you receive. Diligence, the final competency, addresses the ethical and safety aspects of working with AI. She can make those four names her slide headings, with Diligence last, and sort her existing tips beneath them.